**Why old chats and projects remain in a Claude Enterprise organization**

Conversations and projects that have been inactive for a long time are still stored if nobody has told Claude when to remove them. On the Enterprise plan, data is kept with no end date until the organization picks a time limit. This is the default behavior, and the setting that replaces it is a custom retention period, which a user with the Primary Owner or Owner role configures.